**I see both `service_accounts.workspaces` and `workspaces.service_accounts` in the Anthropic Python SDK. Aren't these just mirror copies?**

They cover the same relationship, a service account's membership in a workspace, and share the type `BetaServiceAccountWorkspaceMember`, but their method sets differ. Both are in the beta namespace. `client.beta.organization.service_accounts.workspaces` starts from a service account and offers `list`, `add` and `remove`. `client.beta.organization.workspaces.service_accounts` starts from a workspace and offers `retrieve`, `update`, `list`, `add` and `remove`. Reading or changing one membership with `retrieve` or `update` is possible only from the workspace side.

```python
# From a service account
client.beta.organization.service_accounts.workspaces.list(service_account_id)

# From a workspace
client.beta.organization.workspaces.service_accounts.retrieve(
    service_account_id, workspace_id=workspace_id
)
```